A biotech analyst has a folder of registry records and papers and wonders whether a trial forecast will stick to that folder or go looking online as well.

For the Clinical Trial Forecast skill, in Anthropic's anthropics/life-sciences GitHub repository, the answer is written in a reference file, reference/sources.md. The skill estimates the probability that a registered clinical trial meets its goal, with separate sub-agents doing each step, and that file sets out which sources each step may use and how.

The choice belongs to the analyst: the person decides at launch what the run may use. There are two kinds of source. One is the run's own files. The other is outside tools that the person allowed. A run may have either kind or both, so she can launch on her folder alone or add permitted outside tools to it.